A Plugin that has no installation setting of its own takes its organization-wide setting from the default of the plugin marketplace that holds it. This holds for Plugins already in the marketplace when the default is set and for those that join it later. In a Claude Enterprise organization, that default is set with the Update Plugin Marketplace endpoint of the Claude API's Plugins API (`POST /v1/organizations/plugin_marketplaces/{marketplace_id}`), which applies to the organization's own marketplaces.